"Get it now" is the button on the Claude for Outlook listing page that installs the add-in. Outlook add-ins are installed on a mailbox, not on a device, so the account signed in to the listing page matters. If the button does nothing or returns to the same page, sign in to the listing page with the same Microsoft account that you use in Outlook, then select "Get it now" again.